`set_messages_params()` in Python and `setMessagesParams()` in TypeScript both change request parameters of the Claude SDK tool runner (beta) from inside its loop, but their side effects differ. The Python method doesn't take over message history, so the runner goes on appending the assistant message and tool result automatically:

```python
for message in runner:
    runner.set_messages_params(lambda params: {**params, "max_tokens": 2048})
```

The TypeScript method marks the state as modified. The assistant message and tool result from that iteration are dropped, and the next request is sent with your state.